Fit is one of three scoring components in the lead-finder skill of Anthropic's Small Business plugin, and it makes up 40% of a lead's score. It measures how closely a company matches the profile from `icp_method.md`, on a 0 to 10 scale. A 9–10 matches every profile criterion. A 7–8 matches the core criteria but is off on one secondary dimension. A 5–6 is plausible but missing something that matters. A 3–4 is adjacent and worth including only if signal, meaning evidence of current activity at the company, is strong. A company at 0–2 is not included.